Whenever Hannah wants to try her team's MCP server against the newer protocol from the terminal, she edits the shared config file, runs her check, and edits the file back. Twice now she has forgotten to revert it.

The MCP Inspector's CLI and TUI have a flag that removes those edits. Both read the server's `protocolEra` field from the catalog or config file. That field holds the protocol era: `legacy` for MCP before the 2026-07-28 revision, `modern` for that revision, or `auto` to probe and fall back. The flag `--protocol-era <legacy|auto|modern>` overrides the file's value.

Hannah adds this to her usual Inspector CLI or TUI command:

```bash
--protocol-era modern
```

The override lasts for that single run. On the next run without the flag, the CLI or TUI uses the `protocolEra` value from the file again.